**ZDX Skills and Their Matching Commands in the Zscaler Plugin for Claude**

ZDX is Zscaler's digital experience product. The Zscaler plugin in the Claude marketplace ships skills and slash commands alongside the Zscaler MCP Server, which runs on the user's computer, and three ZDX topics appear in it both as a skill and as a command.

| Topic | Skill | Slash command |
|---|---|---|
| Application health | `zdx-analyze-application-health` | `/app-health` |
| Software inventory | `zdx-audit-software-inventory` | `/audit-software` |
| Experience by place or team | `zdx-compare-location-experience` | `/compare-locations` |

**Application health.** The skill examines one or more monitored applications across the organization. It relies on ZDX scores, metrics, and affected-user breakdowns, and it identifies which applications are degraded. The `/app-health` command likewise analyzes application health organization-wide from ZDX scores and metrics.

**Software inventory.** Here the subject is what is installed on the organization's devices. The skill lists installed software from ZDX data, filters by location, department, or user, and drills into the details of specific software versions. The listing gives `/audit-software` a stated purpose: auditing software inventory across devices with ZDX data for compliance and vulnerability assessment.

**Experience by place or team.** This skill sets locations, departments, and geolocations side by side using ZDX data. It identifies which offices or regions have the best and the worst experience for specific applications. The `/compare-locations` command compares digital experience across locations, departments, or geolocations with ZDX as well.

The three pairs answer different questions: which applications are degraded, what software is installed, and where the experience is best or worst.